**Q: The self-hosted sandbox examples for Claude Managed Agents are all Docker, aren't they?**

Not all of them. In the `self-hosted-sandboxes/` quickstart of Anthropic's claude-quickstarts repository, which runs sessions on hardware you control, `archil/` and `openshell/` both replace the Docker containers.

`archil/` uses Archil persistent sandboxes that all mount one SEC EDGAR disk, so parallel analyst sessions work on 70 GB of filings in place.

`openshell/` uses NVIDIA OpenShell sandboxes. A `policy.yaml` confines each one to a filesystem allowlist and six routes on `api.anthropic.com`. This variant is all CLI, and it pipes the per-session token to `ant beta:worker run` over stdin so the environment key stays on the host.